**Q: I sent a `user.mcp_elicitation_response` on Bedrock Managed Agents and got the event echoed back, with `processed_at` null. Was my answer used?**

The echo doesn't tell you. In the beta Managed Agents API on Amazon Bedrock, the response to a send-events request contains this event for every answer, including one the service did not apply. `processed_at` is the time the answer was applied and stays null until then, so in that response it is always null.

Check the event list, which holds only the answer the service applied:

```
GET /anthropic/v1/sessions/{session_id}/events?types[]=user.mcp_elicitation_response
```

Match on `mcp_elicitation_id`, the id of the `agent.mcp_elicitation` event being answered. If the service doesn't support MCP elicitation, this filter fails with a 400 error.